**`/claude-api` (bundled Claude Code skill)**

`/claude-api` is a skill bundled with Claude Code. It loads reference material on the Claude API and Managed Agents for the language your project uses. Claude also activates it automatically when your code imports `anthropic` or `@anthropic-ai/sdk`. The skill offers several workflows, each started by typing a subcommand after the skill name at the Claude Code prompt:

```text
/claude-api migrate
```